The fhir-developer-skill, part of the Claude for Healthcare plugin in Anthropic's anthropics/healthcare repository, covers five topics for FHIR R4. These are the structure of resources, the fields each resource requires, value sets (the allowed enum values for status codes, gender and intent), coding systems (LOINC, SNOMED, RxNorm and ICD-10), and error handling with OperationOutcome, the FHIR resource returned to describe an error.